**Troubleshooting: our nonprofit handles health records and wants to use Claude**

*Situation.* Your organization has Claude on the Team or Enterprise plan, and staff are asking whether protected health information (PHI) can go into it.

*First check: does HIPAA cover you?* The answer depends on the services you provide and who you provide them for. Anthropic can't make that determination on your behalf. If you aren't sure, ask your legal counsel or compliance lead, and do so before any client health details go into Claude.

*Second check: do you have a BAA?* A clinic, a health plan, or an organization that handles health records for one needs a Business Associate Agreement (BAA) with Anthropic before PHI goes into Claude. The BAA is available with the HIPAA-ready configuration on Enterprise plans. It isn't available on Team.

*Resolution by case:*

- **Covered by HIPAA and on Team.** Keep PHI out of Claude entirely. Claude remains usable for everything else, including grant writing, board reports, policies and de-identified program summaries.
- **Covered by HIPAA, on Team, and PHI is central to the work you want help with.** Contact Anthropic's sales team about Enterprise.
- **Covered by HIPAA and on Enterprise.** PHI needs the BAA, which is available with the HIPAA-ready configuration, so confirm that your organization has both before staff enter PHI.
- **Unsure whether you're covered.** Hold client health details back until counsel or your compliance lead has answered.

This entry isn't legal advice. Where it differs from your organization's agreement with Anthropic, the agreement governs.